Turning a blockchain transaction hash into a picture and a readable account is the job of one skill in the TRES Finance plugin for Claude Code. Given a hash, the skill pulls the matching record from TRES Finance, draws every asset movement as a flow diagram, and follows the diagram with a plain-language explanation of the events. That skill is TRES Transaction Story, and its name in the plugin is `tres-tx-story`.